**What is `context-management-2025-06-27` doing in this call?**

*Found it in a `betas` list in a Python script I took over. Nothing in the repo mentions "context management", so I can't tell which feature it belongs to.*

That string is the beta header for context editing, a beta feature of the Claude API. In the Anthropic Python SDK you enable context editing by calling `client.beta.messages.create` and listing the header in `betas`. The name can mislead: the feature is called context editing, while the header reads `context-management` followed by the date. A complete request looks like this:

```python
from anthropic import Anthropic

client = Anthropic()

response = client.beta.messages.create(
    model="claude-opus-5-6",
    max_tokens=1024,
    messages=[{"role": "user", "content": "Hello, Claude"}],
    betas=["context-management-2025-06-27"],
)
```